# Security note: who allowed this call?

In a Claude Managed Agents session with async tools, the agent writes scripts that call its tools. A script with access to a Developer API key or a Claude API access token can confirm its own call, so don't give the agent one. A Python SDK client adds its own checks.

A custom tool call with `evaluated_permission` of `ask` takes two replies in order. The client sends `user.tool_confirmation` with `tool_use_id` and `result`. After the server echoes `"allow"` and the tool has run, it sends `user.custom_tool_result` with `custom_tool_use_id`, `content` and `is_error`. For `agent.tool_use` and `agent.mcp_tool_use` calls marked `ask`, the confirmation is the only reply.

**The echo triggers the run but doesn't authorize it.** The call leaves the `asked` dictionary of waiting calls on any result. Authority comes from `approved`, a set filled only by this client's approval function.

```python
call = asked.pop(event.tool_use_id, None)
if call and event.result == "allow" and call.id not in closed:
    threading.Thread(target=run, args=(call,)).start()

# inside run(call), within a try block
if call.evaluated_permission == "ask" and call.id not in approved:
    raise PermissionError("this client didn't approve the call")
```

The client catches that exception and sends it as an error result.

**Doubt means no.** An exception in your `approve(call)` becomes `"deny"`, and an unattended `approve` should deny. A custom call with an `evaluated_permission` the client doesn't recognize raises `RuntimeError` and never runs.

**An answered call isn't started.** The `closed` set collects call IDs from `user.custom_tool_result`, `agent.tool_result`, `user.tool_result` and `agent.mcp_tool_result`. It is consulted at the tool-use event and at the echo, and your tool should look once more before anything irreversible.